**Quick availability check on comparing Claude effort levels: release status, platforms, ZDR?**

The status is stable. Comparing effort levels means sending one prompt at each `effort` value, the setting for how many tokens Claude spends on a response, and comparing tokens and time. It is stable on all of these platforms:

- Claude API
- Claude Platform on AWS
- Amazon Bedrock
- Amazon Bedrock (bedrock-runtime)
- Microsoft Foundry
- Claude Models on Google Cloud (Anthropic managed)
- Claude Models on Google Cloud (Google managed)

On ZDR (zero data retention), it is eligible, with one condition: restrictions apply to Covered Models. Separately from the platform, check your model, because the available effort levels differ between models and only some support `xhigh` and `max`.